After moving a language tutoring app from the Claude API to Microsoft Foundry, a developer gets a 400 `invalid_request_error` that seems to name a service the team never chose:

```text
The `fallbacks` parameter is not supported for Azure AI Foundry requests.
```

The requests are not going to the wrong place. "Azure AI Foundry" in this message is another name for Microsoft Foundry, the platform the app now uses.

The actual cause is a leftover parameter. On the Claude API, the app set `fallbacks` to use server-side fallback, the beta feature that retries a refused request on another model. Microsoft Foundry does not offer that feature, so it rejects requests that carry the field. The developer should drop `fallbacks` from the Foundry requests and handle refusals with client-side fallback or with retry code in the app.